"The browser tools worked in this repository last week, and now they are gone." A front-end developer, Mei, had relied on her team's project settings to let Claude work in her browser, and after updating Claude Code nothing switched on by itself.

The cause is a deliberate change to Claude in Chrome. In Claude Code 2.1.290, released on October 5, 2026, a project's settings files lost the ability to turn Claude in Chrome on. Editing the project's settings again will not bring it back.

Three routes remain open to Mei. She can start Claude Code with the `--chrome` flag, she can use the `/chrome` command inside a session, or she can turn it on in her own user settings. For a launch from the terminal, the flag looks like this:

```
claude --chrome
```